**Q: Is there a cap on how many credentials one Claude Tag Bundle can store? My provisioning job just got a 400 with `credential_limit_exceeded`.**

Yes, each Bundle has a credential limit, and that error code means yours has reached it. The Claude Tag API (in beta, for Claude Enterprise organizations only) sends it with status `400` and this message:

```text
the bundle holds as many credentials as it can
```

You have two ways forward. Delete one of the Bundle's existing credentials first and then add the new one, or add the new credential to another Bundle. Deleting a credential can't be undone, and it might hold a secret that you can't restore, so pick one that is no longer needed. A read-only credential can't be deleted through the API; that change is made in claude.ai.